**An entry's own priority in Claude Tag**

Priority is a setting that a Claude Tag domain entry can have, and it moves the entry to a different place in the order of precedence, the sequence in which Bundles are checked for a match. The Claude Tag API can't set a priority, so an entry that has one is read-only: `read_only` is `true`, and updates or deletes return `400` with `domain_read_only`. The API, a beta for Claude Enterprise organizations only, doesn't show the priority.